`web_fetch_tool_result` holds an error with the code `max_uses_exceeded` when Claude calls web fetch directly more times than the tool's `max_uses` parameter permits in a turn. A different outcome applies when the calls come from code execution, as they do with dynamic filtering in `web_fetch_20260209` and later: once Claude exceeds the allowed number there, the code execution run ends with an error. In the Claude Messages API, `max_uses` has no default, and failed fetches count toward it.